The Claude Connectors API is a beta API, and its List Connector RBAC Roles endpoint (`GET /v1/organizations/connectors/{connector_id}/rbac_roles`) shares that status. Only Claude Enterprise organizations have access to it. Two kinds of organization are excluded: Claude Platform organizations, also called Claude Console organizations, and organizations that have HIPAA readiness enabled.